# Worked example: Claude for Outlook sends a model ID that nobody chose

A company routes the Claude Office add-ins through an LLM gateway that uses the default `gateway_api_format: anthropic`. The gateway serves a supported Claude Opus model, but only under an alias that doesn't include the Anthropic model ID. In Outlook, a user sees no model menu, and every message fails.

**Collecting evidence.** The user selects Copy error details beside the error (the copy icon does the same) and pastes the result into a text editor. The `status` line, which holds the HTTP status, shows 404. The `model` line, which holds the ID that Outlook sent, shows `claude-opus-4-7`. Below `Raw error` is the gateway's own explanation.

**Explaining the ID.** Nobody configured `claude-opus-4-7`. Outlook accepted none of the gateway's IDs, and in that situation, on an `anthropic`-format gateway or on Foundry direct, it usually sends each message to `claude-opus-4-7`. Had the gateway served Claude Opus 4.7 under exactly that ID, the messages would have worked with no menu visible.

**Explaining the wording.** This gateway refused the ID with 404, so the chat pane names the model and says that it "isn't available in your organization's Claude setup. Ask your administrator to enable it." Another gateway could refuse the same ID with a different status, and the text would change:

| Status | Opening of the error |
| - | - |
| 400 | "Something went wrong with your request." |
| 403 | "Access denied." (the gateway's own message can follow) |

Other statuses, and some gateway messages, produce other errors.

**Next step.** The user doesn't manage the connection, so the pasted text goes to the IT team.